Ways to connect an unsupported plant system are held back until after the gaps list, unless the user explicitly asks, for instance "what are our connector options." A request for "just the systems part" does not bring them forward. When such a system is first named, Claude only says it will run on exports and notes the name for Step 12; it does not search, describe setup or mention the `custom-connector` skill. This sequencing comes from the `onboarding` skill of Claude for Manufacturing.